**Q: Same `ant` script, two machines, and they appear to hit the Claude API as different identities. How can I compare what each one is using?**

A: Run this on both machines and compare the results:

```bash
ant auth status
```

The command prints the credential source that the CLI selected, which is one of an API key environment variable, an OAuth sign-in, federation, Google Cloud, or a profile. It also prints the active profile, the workspace that the active token is scoped to, and the configuration directory paths. That makes it the tool for diagnosing why a workload picked the wrong credential or workspace. Focus on the rows marked `(active)`, since they show which credential source and workspace won. It is a status report, not a health check, so read the output and don't script against the exit status.